The PHI condition for Enterprise Frontier Safeguards (EFS, in beta) works like this on Claude Platform: accepting the terms gives access only to organizations that don't process protected health information (PHI), and a Business Associate Agreement (BAA) with Anthropic makes no exception. A company holding both a BAA and Legacy Zero Data Retention (ZDR) should use EFS in a new organization. It must not confirm that its current organization is free of PHI, whether in the Verification Portal or through its account team.